# Lecture notes: dividing the work in an MCP connector request

The Model Context Protocol (MCP) connector is a beta feature of Claude's Messages API. One way to learn it is to ask which party does which job.

**The Messages API makes the connection.** It reaches remote MCP servers itself and makes their tools available to Claude, so the application contains no MCP client. The coverage is narrow: tool calls are the one part of the MCP specification that the connector currently supports.

**The developer describes the setup.** Two pieces travel with every request:

1. `mcp_servers`, an array that says where each server is and how to authenticate to it.
2. An `mcp_toolset` entry inside `tools`, which says which of the server's tools are enabled and how they are configured.

Because both pieces are request parameters, a later request that needs the same server sends them again.

**The model decides when a tool is called.** A supported model such as `claude-opus-5-6` calls an MCP tool when the user's request maps to the capability that the tool describes. With a Jira server attached, "search Jira for open bugs" names the job outright. "What's blocking the release?" never mentions Jira, yet it maps to the server's tools implicitly, and that counts too.

A connected server does not turn every mention of its service into a tool call. Give `claude-opus-5-6` a Notion server and ask "how do Notion databases work?", and it replies directly, because the question is one of general knowledge. Ask "what's in my Projects database?", and it uses the tool.

**Review question.** Where does a server's URL belong? It belongs in `mcp_servers`, with the other connection details.